`helm install` deploys version 0.1.2 of the `cma-sandboxes` chart, which runs one Claude Managed Agents (beta) sandbox per session, into the `cma` namespace with your settings from `cma-values.yaml`:

```bash
helm install cma \
  oci://us-docker.pkg.dev/anthropic-public-registry/sandboxes/charts/cma-sandboxes \
  --version 0.1.2 \
  --namespace cma \
  -f cma-values.yaml \
  --wait
```

Follow it with the preflight check. The install guide, `sandboxes/kubernetes/README.md` in the `anthropics/anthropic-cli` GitHub repository, describes that check along with setup for each cluster type, upgrades, and key rotation.